Default values apply to all trace settings of an Anthropic telemetry destination unless its Terraform configuration specifies them. The settings that control the traces a destination receives are grouped under one argument that may be omitted entirely; one of them is `traces.endpoint_url`, used when a collector takes traces on another path. In the Anthropic Terraform provider, that argument is `traces` on the `anthropic_telemetry_destination` resource.